"Quick Checks (Backend + UI)" is a step in the Cobrowse runbook of the Zoom plugin for Claude, and it lists three things to verify in a Zoom Cobrowse integration. The backend config endpoint should return the expected credential flags. The customer page should show a single Support PIN from the SDK event. The agent page's join should use the same Support PIN and return an actionable response, not a generic 404.